**Q: Can I get the full text of a case through Westlaw Deep Research in Claude?**

Retrieving the full text of a specific document is outside what the `cocounsel-legal:deep-research` skill is for, and Claude is told to suggest the traditional search box on Westlaw instead. The skill, part of the CoCounsel Legal plugin, makes that same suggestion for two other kinds of request. One is summarizing what a specific statute, regulation, or treatise says on its own, with the example "what does the California Evidence Code say about hearsay?" The other is a Terms and Connectors query, meaning a boolean search.